Raising effort for one hard turn, or running at `max`, can each produce a 400 response from the Claude API on Claude Sonnet 5.5. The first fails because a per-message `output_config.effort` (in beta) may not depart from the current level in this mode; the second fails because `xhigh` and `max` are outside the range it allows. Adaptive thinking is required for turn-by-turn effort changes. The mode behind both errors is `thinking: {"type": "between_tools"}`.